**Q: Moving the Claude Code Base Action to Workload Identity Federation. Which inputs, and can my API key stay in the step as a backup?**

Remove the key. `anthropic_api_key` or `claude_code_oauth_token` must not be set alongside the federation inputs, because a static credential takes precedence and federation will not be used. Federation exchanges the workflow's GitHub OIDC token for a short-lived access token and requires the `id-token: write` permission on the job. The README's example sets three inputs: `anthropic_federation_rule_id` (an `fdrl_` ID), `anthropic_organization_id` (a UUID) and `anthropic_service_account_id` (an `svac_` ID).

```yaml
permissions:
  contents: read
  id-token: write

steps:
  - name: Run Claude Code with workload identity federation
    uses: anthropics/claude-code-base-action@beta
    with:
      prompt: "Your prompt here"
      anthropic_federation_rule_id: fdrl_xxxxxxxxxxxx
      anthropic_organization_id: 00000000-0000-0000-0000-000000000000
      anthropic_service_account_id: svac_xxxxxxxxxxxx
```